**When access came back for Claude Fable 5, was Claude Mythos 5 left out? A friend told me only one of them returned.**

Your friend was mistaken. On July 1, 2026, Anthropic restored access to both Claude Fable 5 and Claude Mythos 5, and published a statement at anthropic.com/news/redeploying-fable-5.

The two models had different audiences from the start, which may be where the confusion came from. At their launch on June 9, 2026, Claude Fable 5 (`claude-fable-5`) was open to all customers, while Claude Mythos 5 (`claude-mythos-5`) was for Project Glasswing participants. The July 1, 2026 restoration named both models.